**Q: I've done enough integration projects to know the data is usually messy. How did Syracuse University get Claude to understand the rules behind its data?**

Anthropic's case study says that building Syracuse's Claude-based agentic platform was the straightforward part, and getting the university's data ready was not. Few people fully understand the data relationships and rules that have accumulated over decades. Andrew Joncas, Assistant Vice President of Enterprise Data and AI, said, "The groups we're working with have never been asked to define the university through its data and through its processes before."

His team's answer was to record departmental meetings in which staff debated the rules governing their own data. The transcripts were then fed into Claude so that it could learn the governing logic.